A connector that re-lists its tools without the `inline-tools-2026-09-15` beta alters content already sent, and it has no natural append-only fix. On Claude API models with preserved thinking, such as Claude Mythos 5.2, the outcome for such an edit is a decision, not a code change. The developer measures the cost, explicitly sets `"error"` (fail the request) or `"drop_block"` (degrade and keep serving), and writes down the measurement, cost and setting so that nobody reargues it. `"error"` stays out of production while an unfixed cause remains. The migration report labels the cause "measured and decided".